**Troubleshooting: "Our Claude assistant covers one field, so we classified it as non-promptable"**

**Situation.** A team has built a legal research assistant on Claude Platform. Its customers (end customers) type questions into a text box and read Claude's replies unchanged. A system prompt tells Claude to stay on legal topics. The team marked the offering non-promptable, the class for offerings that reliably limit the instructions to Claude, the output, or both.

**Diagnosis.** The offering is promptable. An assistant devoted to a single field, legal research included, stays promptable if end customers can ask in their own words and get Claude's answers as written.

**Why the instructions aren't limited.** Instructions count as open-ended whenever end customers can type their own requests, even when the product adds a system prompt. They count as limited when end customers click a button, pick an option, or supply content while only you write the instructions.

**Why the system prompt doesn't settle it.** No offering becomes non-promptable through a system prompt alone. The product needs guardrails that enforce the limit on instructions or on output.

**What to do.** If the team is unsure of the class, it should contact its Anthropic account team before going live and describe three things:

- what end customers can enter
- what end customers see
- how the product enforces the limit

Until the account team answers, the offering should be treated as promptable.